**Worked example: finding what changed in `case_17`**

A team is hill-climbing a Claude-powered app with the `/claude-api hillclimb` workflow: each round applies one change and reruns a fixed eval. They want to know how the training case `case_17` behaves now compared with the baseline.

They start with `trajectory/scores.tsv`, which has one row per case and one column per round. The `case_17` row shows its mean primary-metric score in each round. The report builder, full or lite, derived those cells from the `results.jsonl` files.

Next they read the header for the variant, `v2/summary.json`:

```json
{ "description": "Enable web_search tool",
  "target": "system_prompt",
  "suspicious": "val lift not replicated on a second seed" }
```

All three fields are optional, and `target` accepts `"system_prompt"`, `"skill"`, `"tools"` or `"code"`. The file describes the variant and holds no aggregate statistics.

The behavior itself is in the traces. Every `traces/<id>_rep<k>.json` file stores one verbatim conversation as a JSON list of `{role, content, thinking?, name?}` turns:

```json
[ {"role": "system", "content": "..."},
  {"role": "user", "content": "..."},
  {"role": "tool_call", "name": "web_search", "content": "..."},
  {"role": "tool_result", "content": "..."},
  {"role": "assistant", "content": "..."} ]
```

Those five roles are the permitted values. Between rounds, the analyzer (the step that reads transcripts and proposes the next change) works from these directories. Since traces are kept for every round with a file for each rep, it can diff `baseline/traces/case_17_rep0.json` against `v2/traces/case_17_rep0.json` and see exactly which behavior differs.